**Can Claude Code do two-step shortcuts, where I press one combo and then another? How fast do I have to be?**

Yes. Claude Code calls this a chord: a sequence of keystrokes that you write in `~/.claude/keybindings.json` with spaces between them. The `+` sign joins keys into one keystroke, and the space separates one keystroke from the next:

```text
ctrl+k ctrl+s   Press Ctrl+K, release, then Ctrl+S
```

You get 3 seconds between keystrokes. Each one has to come within 3 seconds of the previous one; after a longer pause, Claude Code cancels the chord and shows a brief notice telling you so. Agent view, opened with `claude agents`, is an exception, since bindings there fire on single keystrokes.